**Endpoint pins and the `allowedProviders` setting in Claude Code**

`allowedProviders` is a managed setting (Claude Code v2.1.285 or later) that lists the services a machine may use to reach Claude. For traffic that leaves a provider's own service, naming the provider is not enough. The administrator must also supply a *pin*, which is the value of an endpoint variable set in a managed `env` block. Claude Code admits such a session only if the session's value is the same as the pin.

Three kinds of endpoint need a pin:

- **`"customEndpoint"` sessions.** The pinned variable is the one that names the host, such as `ANTHROPIC_BASE_URL`.
- **Amazon Bedrock with a redirected endpoint.** The AWS SDK variables `AWS_ENDPOINT_URL`, `AWS_ENDPOINT_URL_BEDROCK`, and `AWS_ENDPOINT_URL_BEDROCK_RUNTIME` need a pin when they point outside Bedrock's own service. The session is still classed as `"bedrock"` and does not become `"customEndpoint"`.
- **A gateway sign-in's URL.** Here the `forceLoginGatewayUrl` value in the machine's own managed settings also counts as the pin.

Not every managed `env` block can supply a pin. When an administrator source on the machine, meaning an MDM policy or a managed settings file, sets a list, only the `env` blocks of the machine's own administrator sources count. When server-managed settings are the only place that sets a list, an `env` value in those server-managed settings counts too.

Two things fall outside the check. The list doesn't judge a cloud provider's credential and tenancy variables, and it doesn't judge the network path, such as `HTTPS_PROXY` and certificate settings.